Lucía leads a small research team and wanted her people limited to the strongest model on offer. In her group's policy on the Claude apps gateway she wrote `availableModels: [best]` and switched on enforcement, then asked the gateway administrator to check it before deployment.

The administrator changed one word. The Claude apps gateway doesn't match `best` to a model, so that entry in an `availableModels` allow-list should be replaced with the alias `opus`:

```yaml
managed:
  policies:
    - match: { groups: [research] }
      cli:
        availableModels: [opus]
        enforceAvailableModels: true
```

With an alias in the list and `enforceAvailableModels: true` in the same `cli` block, Claude Code sessions start on a listed model and the Default option in `/model` resolves to it. The correction matters because an allow-list that excludes Claude Code's default model can make requests fail with a `400` until the developer picks a listed model.